Six events commonly force a product roadmap to change. Leadership may set a new strategic priority, or customer feedback and research may shift priorities. A technical discovery can alter estimates, and another team can slip on a dependency. Resources change when the team grows, shrinks or loses a key person, and a competitor's move can demand a response. This list of triggers appears in roadmap-update, a skill in Anthropic's product-management plugin.